`option.WithMaxRetries(5)` placed after the params struct in a method call gives that one request up to five retries in the Anthropic Go SDK. The client's own setting, which is 2 unless configured otherwise, stays in force for other calls. The same option function serves both purposes; its position, in the method call or in `anthropic.NewClient`, decides the scope.

```go
client.Messages.New(
	context.TODO(),
	anthropic.MessageNewParams{
		MaxTokens: 1024,
		Messages: []anthropic.MessageParam{
			anthropic.NewUserMessage(anthropic.NewTextBlock("What is a quaternion?")),
		},
		Model: anthropic.ModelClaudeOpus5_6,
	},
	option.WithMaxRetries(5),
)
```